# Handoff note: the reporting assistant and its MCP servers

This note is for whoever maintains the reporting assistant next. The assistant calls Claude's Messages API with the MCP connector, a beta feature for using tools on remote Model Context Protocol (MCP) servers.

**Servers.** Each request attaches two servers, one for tickets and one for charts, which works because the connector accepts multiple MCP servers in a single request. The chart server's tools return images, and the connector supports getting images such as charts and screenshots from MCP tools.

**Adding a server.** It must be publicly exposed through HTTP, over either SSE or Streamable HTTP, at a `url` that starts with `https://`. A local STDIO server cannot be connected directly.

**Credentials.** We pass `mcp_servers` on every request, and the OAuth token for the ticket server goes in its `authorization_token` field. A port to Managed Agents would change this: the servers would be declared on the agent, each session would reference a vault for credentials, and the agent definition would contain no secrets.

**Tuning.** The assistant runs on `claude-sonnet-5-5`. To make that model more or less ready to call MCP tools, change the system prompt.

**Switching models.** The connector supports these 5-series alternatives to `claude-sonnet-5-5`:

* Sonnet: `claude-sonnet-5-6`, `claude-sonnet-5`
* Haiku: `claude-haiku-5-5`
* Opus: `claude-opus-5-6`, `claude-opus-5-5`, `claude-opus-5`
* Mythos: `claude-mythos-5-2`, `claude-mythos-5-1`, `claude-mythos-5`
* Fable: `claude-fable-5-2`, `claude-fable-5-1`, `claude-fable-5`

The model `claude-mythos-preview` is on the supported list too.